Code leaving Amazon Bedrock needs its Claude model strings updated. A `bedrock-runtime` integration names the model `anthropic.claude-haiku-4-5-20251001-v1:0` behind an inference profile prefix, either `us.` or `global.`, while a `bedrock-mantle` integration sends `anthropic.claude-haiku-4-5`. After migration to Claude Platform on AWS, both forms become the shorter ID `claude-haiku-4-5`.